The saved checkpoint in Access Transparency transparency log verification (beta) belongs to one child organization. A checkpoint is a short statement, signed by the log's operator, that commits to every entry so far through a Merkle tree hash, and a verifier keeps one so that it can later demand proof that the log still contains those entries unchanged. Since every child organization has its own log, every child has its own saved checkpoint too. Using a single parent-organization Compliance API key for all enrolled children leaves that requirement in place: each child's verification keeps separate state.